A weather-routing agent for sailing charters on Claude Haiku 4.5 fetches forecasts on its first turn. Its developer wants to add "consult the stronger model now," and is unsure whether the sentence belongs beside the forecast data or somewhere else.

Give it a message of its own. For the advisor tool (beta on the Messages API, header `advisor-tool-2026-03-01`), where an executor model consults an advisor model, the nudge follows a fixed order: the assistant turn, a user message with the `tool_result` blocks, then a separate user message with the reminder. In Python, with `results` as the `tool_result` blocks and `NUDGE_TEXT` as the reminder string:

```python
messages.append({"role": "assistant", "content": response.content})
messages.append({"role": "user", "content": results})
messages.append({"role": "user", "content": NUDGE_TEXT})
```

Consecutive user messages are valid. In Anthropic's testing on Claude Haiku 4.5 and Sonnet executors, this shape behaved the same as a sibling block inside the results message, and it keeps the reminder clearly apart from tool output.